`TLS connect error` and `SSL/TLS secure channel` are Claude Code certificate errors fixed by updating CA (certificate authority) certificates. `unable to get local issuer certificate` has its own remedy, which is configuring corporate CA certificates. `CRYPT_E_NO_REVOCATION_CHECK` and `CRYPT_E_REVOCATION_OFFLINE` concern certificate revocation checks that are blocked, and they require working around those blocked checks.